**Which model launched on five platforms in July 2026?**

On July 24, 2026, a new model appeared on Claude in Microsoft Foundry, Claude Models on Google Cloud (Google managed), Claude Platform on AWS, Claude in Amazon Bedrock and the Claude API. Its rate of $5 / $25 USD per million tokens (MTok) matched that of Claude Opus 4.8, and Anthropic called it a step-change improvement over that model. The release was Claude Opus 5, and its ID is:

```
claude-opus-5
```